Spanish-speaking attendees may need a registration form whose labels and dropdown options appear in their language, with the structure and design unchanged from the original. Other situations call for a variant aimed at a different user group or adjusted for a particular event. Each of these adaptations of an interactive PDF form can be requested from Claude, which handles translation, customization and event-specific changes through follow-up prompts.